One wrongly deleted table among many routine successes barely moves an average, since the easy cases swamp it. An eval of a Claude API agent that can delete data or take other irreversible actions needs a summary in which such a rare, high-stakes event is not diluted. Fail-on-any and worst-case aggregation provide that summary. Averaging stays appropriate for the separate question of how good the typical result is.